**Q: I'm fairly new to this. I built a little assistant with Claude's Messages API and gave it some tools. It works, but whenever it uses a tool, people just stare at a blank screen and wonder whether it crashed. Can I show them something in the meantime?**

Yes, stream the response. With streaming, your app receives Claude's response as it is produced instead of all at the end, so users can see which tool Claude chose while they wait. That shows them what is happening in place of a blank screen.

If you also want the wait itself to be shorter, run independent tool calls in parallel, meaning calls that don't depend on each other's results.